`/web-setup` is a Claude Code command, run in the terminal, that sends the local `gh` CLI token to the user's Claude account:

```
/web-setup
```

Afterward, cloud sessions can reach any repository the token can access, whether or not the Claude GitHub App is installed there. It suits individual developers who already use `gh`. Organizations with Zero Data Retention enabled can't use it, and neither can those with the HIPAA configuration applied. On Team and Enterprise plans the command stays hidden while the **Quick setup** setting is off.